"Anthropic's Claude on Google Cloud models" is the Google Cloud documentation page to start from when you want a Covered Model other than Claude Opus 5.6 on Claude Models on Google Cloud (Google managed). Covered Models require 30-day data retention unless you qualify for zero data retention. To meet that requirement, open the model's own page from there and follow the steps to enable the model. Google Cloud governs data handling for this offering, and its "Agent Platform and zero data retention" page has the details.